A freelance developer has agreed to add video meetings to a client's Mac desktop app and wants a checklist of every setting to gather before writing code. The Zoom plugin in Anthropic's knowledge-work-plugins GitHub repository, under `partner-built/zoom-plugin`, has a reference file for this. The plugin is a Claude plugin for planning, building and debugging Zoom integrations, and its macOS Meeting SDK environment variables reference lists six values:

```
ZOOM_SDK_KEY
ZOOM_SDK_SECRET
ZOOM_MEETING_NUMBER
ZOOM_MEETING_PASSWORD
ZOOM_ROLE
ZOOM_ZAK
```

The reference marks the key, the secret and the role as required. The meeting number is needed to join or start a meeting, the password is conditional, and `ZOOM_ZAK` applies when a host starts the meeting. For each variable the file also gives its purpose and where its value is found.